# Session duration controls for Claude organizations

A session is the signed-in state that lets a person keep using Claude without logging in again. By default, a session lasts as long as its user stays active, so someone who keeps working in Claude keeps the same session.

Session duration controls replace that open-ended behavior with a ceiling. The setting is named **Shortened session length**, and it sets a maximum session length that covers all users in the organization. Once it is on, each user has to sign in again after the chosen period. Activity does not extend the limit: a person who has been using Claude steadily throughout is still asked to sign in when the period ends.

The reason to accept those extra sign-ins is security. If a session is compromised, the maximum length limits how long that session could remain valid, which helps protect the organization.

## Who can configure it

On Enterprise plans, three kinds of people have access to the setting:

- Owners
- Primary Owners
- Members with a custom role whose Identity & Access permission is set to "Can manage"

Console Admins can also use the feature, from their Console account.

The third Enterprise category means that the task does not have to sit with an Owner or Primary Owner. A member holding a custom role qualifies, on the condition that the role's Identity & Access permission is at "Can manage."